**Q: I'm playing with the merchant agent console from commerce-agents. If it stages a markdown and I type "yes, approved" in the chat, it'll apply it, right?**

Not by default. In interactive mode, the `merchant_agent_sdk` console (`main.py`) acts as the approval host. After each turn it asks `y/N` for every change that turn staged, and the `apply_change` tool succeeds only for a change you approved at that prompt. Chat approval works only when you start the console with `--no-host-approval`, which sets `require_host_approval=False`; then an approval typed into the chat applies the change. A third case is `--once`: a single-turn run has no prompt to ask on, so anything it stages stays staged.